All the steps of a pharmacology flashcard job belong together: outline, cards, then quiz. Once the outline call is refused and a backup model answers, the Python developer wants the remaining calls to go straight to that model.

`BetaFallbackState` does this. It belongs to the Claude SDKs' beta client-side fallback middleware, `BetaRefusalFallbackMiddleware` in Python, and holds the position of the fallback entry that took over. Requests that share a state start at that entry.

```python
state = BetaFallbackState()
with state:
    ...  # beta Create a Message calls for one deck
```

Use one state for each conversation, or one for any wider scope whose requests should move together, such as a whole deck job. TypeScript passes the state in the `fallbackState` request option, and C# wraps the calls in `using (state.Use())`. The state lives in memory only.